A brewery's data team sends everything through its Default Workspace: a recipe-scaling script, a label proofreader and an autonomous purchasing agent. Only the agent is meant to get extra safeguards, so a developer has sketched a wrapper that would switch them on call by call, or perhaps just for one model.

Enterprise Frontier Safeguards (EFS, in beta) doesn't work at that level. On Claude Models on Google Cloud (Anthropic managed), once EFS is on for a workspace, it applies to every request to every model in that workspace. The way to cover only some traffic is to split it across separate workspaces.

There is a second obstacle: the Default Workspace can't use EFS at all. The developer drops the wrapper, moves the purchasing agent to a workspace of its own and turns EFS on there. The script and proofreader stay where they are.